No new user message is needed to continue a Claude turn that halted because a server-side tool used up its iterations. In a manual Go SDK loop, the history already ends with the paused assistant reply (added through `resp.ToParam()`), and calling `client.Messages.New` again with that history resumes the work. If a container has appeared in any response so far, send its ID with this request and with all following ones. The condition that identifies this situation is `resp.StopReason == anthropic.StopReasonPauseTurn`, which corresponds to the `pause_turn` stop reason.